Claude Code takes its enterprise network and security configuration from environment variables. These cover proxy servers, custom Certificate Authorities (CAs), and mutual Transport Layer Security (mTLS) authentication. Export the variables in your shell before you launch Claude Code. Shell exports are read a single time, at startup, so a session that is already running does not notice later edits to the shell environment.

```bash
export HTTPS_PROXY=https://proxy.example.com:8080
```